**Q: I'm new to the Claude API and heard I can ask it to condense my conversation history whenever I like. What do I actually send, and what do I get back?**

The feature is called on-demand compaction. Your application sends a parameter named `compaction` at the top level of the request. In return, the Claude API gives you a signed compaction block, which is a summary of the messages you sent.

That block then stands in for those messages: on later requests you send it first, in their place. Anthropic announced on-demand compaction on September 14, 2026 as a beta on select models on the Claude API, used with the `compact-2026-09-04` header.